**400 validation error right after enabling `advisor` in Claude Managed Agents. What should I check?**

Check two things. First, look at agent names. An enabled `advisor` reserves the name `anthropic.advisor`, so the request is rejected if an agent with literally that name sits in the `predefined_agents` list of `subagents` or `workflows`. The advisor model itself can't go in either list anyway; it is configured only through the `advisor` setting.

Second, look at the model pairing. An invalid agent and advisor combination returns a 400 when you save the agent and again when you create a session. The advisor must meet a minimum capability level, and the agent's model can't be more capable than it. Managed Agents is in beta, and advisor models aren't available on Amazon Bedrock.